**Q: Does every create tool in the Legistry connector for Claude have a matching finalize tool?**

Not in the tool list on its Claude marketplace page. Paired create and finalize tools appear for four document types:

- Employment contract: `create_arbeitsvertrag` and `finalize_arbeitsvertrag`
- Loan contract: `create_darlehensvertrag` and `finalize_darlehensvertrag`
- Management contract: `create_managementvertrag` and `finalize_managementvertrag`
- Shareholder resolution: `create_gesellschafterbeschluss` and `finalize_gesellschafterbeschluss`

These are the same four document types that the Legistry connector lets Claude draft for a GmbH or UG. Other create tools, such as `create_rechnung` for invoices and `create_mahnung` for dunning notices, are listed there without a finalize counterpart.